The `--new-deal` interview in the cold-start-interview skill of Anthropic's corporate-legal plugin (claude-for-legal repository) asks for eight items:

- the deal code name
- the side, buy-side or sell-side, which may differ from the house default
- the target or acquirer name
- the location of the VDR (virtual data room), as a folder path or URL
- the deal lead's name
- the signing date and close date, if known
- any deal-specific threshold differences
- the outside counsel firm and lead contact for the deal